The `/kb-article` skill in Anthropic's customer-support plugin (knowledge-work-plugins repository) schedules two monthly and two quarterly knowledge base (KB) activities. Each month, a stale content check flags articles not updated in 6+ months, and an analytics review looks for articles with low helpfulness ratings or high bounce rates. Each quarter, the support team runs an accuracy audit of top-traffic articles, and a gap analysis identifies top ticket topics that have no KB articles.